**Invite link or email invitation: choosing how to add people to a Claude organization**

Claude Team and Enterprise admins can add teammates with individual email invitations or with one shared invite link, which Admins and above can generate, copy, disable and regenerate. The link saves inviting people one at a time. The choice turns mostly on whether you need to review people first.

**Choose email invitations when review is required.** People who join through the link are generally added automatically, whatever the organization's new member approval setting says. Turning approval on therefore does not put link joiners in front of an admin, and individual email invitations are the right tool when members must be reviewed before they join.

**Know the two exceptions.** On some plans, people with a university email address, such as .edu or .ac.uk, do follow the approval setting and may need an admin's approval first. Separately, once the organization has reached its seat limit, requests from anyone using the link wait for an admin.

**Weigh the billing effect before choosing the link.** Each link joiner receives the lowest available seat tier. What happens when no seat is available depends on how the plan was bought:

- On a self-serve Team or Enterprise plan, a seat is purchased automatically and charged to the organization.
- On a sales-assisted plan or a plan purchased through AWS Marketplace, nothing is purchased, and the person's request waits for an admin to review it.

The link suits an admin who wants teammates to join directly and accepts those seat rules.